**Surely small business owners mainly want AI for growing the company, not for routine operations?**

The requests Anthropic collected point the other way. When it asked registrants for the Claude SMB Tour, its workshop series for small business owners, what they wanted AI to do, about two-thirds of requests concerned running the business and a third concerned growing it. Outside of marketing work, reporting was the single most common use case. Lina Ochman, Anthropic's Head of U.S. SMB, gave two sample requests in her September 10, 2026 article: pulling numbers from three systems into the Monday report, and turning an afternoon's discovery call into a new business proposal.